`mcp_server_name_invalid` is avoided by giving each Model Context Protocol server a short name made of ASCII letters, digits, hyphens, and underscores. The Claude Messages API returns this error code in a 400 response on Claude Opus 5.6 and Claude Sonnet 5.6 when an MCP connector (beta) request has a server name that is empty, too long, or contains an unsupported character. This `mcp_servers` entry uses a safe name, `example-mcp`:

```json
{
  "type": "url",
  "url": "https://example-server.modelcontextprotocol.io/sse",
  "name": "example-mcp"
}
```